**Q: Someone mentioned an Anthropic prompt block for finance agents. What is it, and may I reword it to match our style?**

It is called "Payments, account numbers, and financial records", and it goes in your Claude agent's system prompt. Copy it word for word. The stated exception is an agent meant to send payments, which leaves out the two sentences starting `Never initiate` and `Prepare the payment request`. Five areas are covered: full account numbers, claims that a check was done, figures in reports, payments, and messages written in a person's name. Keep in mind that the block guides Claude without enforcing anything, so a person should still approve each call to any tool that can move money.